**Published artifacts in Organization settings**

Published artifacts is a list in Claude under Organization settings > Artifacts, where an Owner or Primary Owner of a Team or Enterprise organization can stop an artifact from being shared, for example after its creator leaves. Find the artifact by name, open its menu, and choose "Stop sharing with [organization name]" or "Delete." Legacy artifacts, which show "Publish" or "Share & copy link" instead of "Share," aren't listed there.